**My `CLAUDE_CODE_OAUTH_TOKEN` expired mid-session. I generated a new one, so won't Claude Code pick it up?**

Generating it is only half the procedure, because you also have to restart. `CLAUDE_CODE_OAUTH_TOKEN` holds an OAuth access token for claude.ai authentication, and Claude Code uses the token you set for the whole session unless you run `/login`.

To replace an expired token, exit the session and generate a new one:

```bash
claude setup-token
```

Put the new value in the variable and launch again:

```bash
export CLAUDE_CODE_OAUTH_TOKEN="your-new-access-token"
claude
```

Don't put the new value in project or local settings, since Claude Code ignores this variable there.